The `.env` file in the Zoom plugin's Hello World Zoom App example holds four variables. `ZOOM_APP_CLIENT_ID` and `ZOOM_APP_CLIENT_SECRET` carry the app's credentials. `ZOOM_APP_REDIRECT_URI` is an ngrok HTTPS URL that ends in `/auth`. `SESSION_SECRET` is meant to be a randomly generated string. The template shows placeholders to replace:

```ini
ZOOM_APP_CLIENT_ID=your_client_id
ZOOM_APP_CLIENT_SECRET=your_client_secret
ZOOM_APP_REDIRECT_URI=https://xxxxx.ngrok.io/auth
SESSION_SECRET=generate_a_random_string_here
```